**Duplicated `videoOptions` block in the React Native Video SDK README**

The `videoOptions` block appears in duplicate in the join example of the package README for the Zoom React Native Video SDK, as reported by the troubleshooting notes of the partner-built Zoom plugin for Claude. The notes file this under "README duplication/quality issues." Their recommended action applies whenever a README snippet and a typed API reference are inconsistent: trust the typed API reference over the snippet.